Nobody at a farm-equipment telematics company can say with confidence which cloud storage belongs to which dealership, because the engineer who configured it kept the details in personal notes. The company's maintenance assistant runs on Claude, and it serves dealerships with Enterprise Frontier Safeguards (EFS), an Anthropic program under which a storage bucket is held either by the platform or by the customer.

Two parts of customer bucket setup address the gap. A platform can find buckets through a bucket lookup, and it can review the setup files.

Knowing who holds each bucket matters later. When a bucket fails its daily check, Anthropic usually emails the platform's organization, not the customer, so the company must tell a dealership that holds its own bucket. The email alone shouldn't be relied on, and such dealerships should check that new objects keep arriving.